**Q: I assumed `allow` entries in Built-in tool policy would pre-approve tools for Claude Code in the terminal. They don't seem to do anything. And our `claude -p` job is getting calls refused. Why?**

Both results are expected. **Built-in tool policy** is on the **Capabilities** page of the Enterprise Admin Console, under **Organization settings > Desktop 3P**, and its `allow` entries have no effect in the terminal.

The `ask` entries do apply. When a tool call matches an `ask` entry, Claude Code asks the developer before making the call. Where nobody can answer, as in a `claude -p` run, Claude Code refuses the call. If your job makes calls that match an `ask` entry, that explains the refusals. The policy requires Claude Code 2.1.339 or later.